**Making an instruction apply from the start of a Claude conversation**

Where a system instruction goes in a Claude Messages API request depends on when it should take effect. An instruction meant to govern Claude from the very first turn belongs at the top level of the request, in the field named `system`. Developers working in Ruby write that name with a trailing underscore, `system_`. Those using the C# or Go SDK capitalize it as `System`. Instructions that should begin only partway through a conversation take a different form, a message with `"role": "system"`, on models that support it.